**Is my proxy buffering Claude's thinking?**

*With `thinking: { type: "adaptive", display: "summarized" }` on Claude Sonnet 5.6, my TypeScript UI sits quiet during thinking and then the summary lands. I've spent an hour checking my network setup. What's holding it back?*

That timing matches how the model behaves on the Claude API. On Claude Sonnet 5.6 and Claude Opus 5.6, a streamed thinking summary arrives only when its thinking block finishes, so there is no summary text to show while the block is in progress.

A placeholder covers the wait. Print it when a thinking block starts:

```typescript
for await (const event of stream) {
  if (
    event.type === "content_block_start" &&
    event.content_block.type === "thinking"
  ) {
    console.log("\n[Thinking...]");
  }
}
```

Here `stream` is the value returned by `client.messages.stream()`. The summary then comes through `event.delta.thinking`.